**Q: Why does `ip-clause-review` put weak assignment language at the very top of the memo?**

The skill, part of the ip-legal plugin in anthropics/claude-for-legal, holds that IP ownership and assignment are the highest-stakes clauses in most agreements, because they are hard to fix later. By its account, failing to get a clean assignment in an employment or consulting agreement surfaces in M&A diligence, in financing and in litigation, sometimes years after the agreement was signed. For that reason, when assignment language is weak or missing in a document that should have it, Claude is told to flag it loudly at the top of the memo, "not buried as one line item among many."